# Code review: instructions and layout in a form-processing Agent Skill

A colleague submitted this draft for the `SKILL.md` of an Agent Skill, the instruction file that Claude reads when the Skill becomes relevant:

```markdown
Details are in reference\guide.md and doc2.md.
analyze_form.py handles the fields.
Write some code to validate the form.
```

**Paths and names.** Claude moves through a Skill's directory the way it would any filesystem, so paths matter. Change the backslash path to `reference/guide.md`. Rename `doc2.md` to something that signals its content, such as `form_validation_rules.md`. If more references are added, group them by domain or feature. A path like `reference/finance.md` helps discovery, and `docs/file1.md` does not.

**Intent for the script.** The second line leaves open whether Claude should execute `analyze_form.py` or study it. Pick one wording. "Run `analyze_form.py` to extract fields" means execute. "See `analyze_form.py` for the extraction algorithm" means read it as reference. Here execution is wanted.

**Generated validation.** The third line asks Claude to produce checking code. Deterministic work belongs in a bundled script, so add `validate_form.py` to the Skill. Running it through bash does not load its full contents into context, and only its output uses tokens.

Revised draft:

```markdown
See reference/guide.md and form_validation_rules.md for details.
Run `analyze_form.py` to extract fields.
Run `validate_form.py` to validate the form.
```

**Before merging.** Send real requests through the Skill and confirm that Claude can navigate the directory structure and reach these files.